**Worked example: matching a project's tasks to ONLYOFFICE Developer Tools skills**

Suppose a developer with a React 19 web app has added the ONLYOFFICE Developer Tools plugin to Claude and has four tasks.

**Task one: a settings screen with a form, a dialog and toast messages.** The `apps-ui-kit` skill fits, because it builds React 19 screens in one's own web app using the ONLYOFFICE UI kit (`@onlyoffice/apps-ui-kit`). The same skill also covers side panels, lists, empty states, theming and translations.

**Task two: a demo of the ONLYOFFICE Document Editor, starting from nothing.** Here the match is `doceditor-integration`, which guides the generation of a whole sample or demo integration from scratch (v8.2.0+). Project scaffolding is part of its guidance, as is the reusable backend versus sample UI decision.

**Task three: a spreadsheet produced on the server.** The developer turns to `web-builder` for the ONLYOFFICE Docs Document Builder API (v8.2.0+). Generation happens server side after the URL of a `.js` builder script is POSTed. Documents, presentations and PDFs can be generated in this way too.

**Task four: an existing csv file needed as xlsx.** Since the file already exists and only its format changes, `web-converter` applies. It gives guidance on the ONLYOFFICE Docs Conversion API (v8.2.0+), which accepts a synchronous or an asynchronous POST. A docx to pdf conversion would go through the same API.